**Q: What's the earliest safe moment to send the next turn when streaming a message thread on the Claude Messages API?**

Send it after the `message_stop` event. A message thread (beta, with the `message-threads-2026-08-12` header on every request) keeps the conversation on the server, and each follow-up is a continue request that names the previous response's `id`. On a stream, that `id` shows up at the start, in `message_start`, so save it there. Hold it until `message_stop` arrives, because a continue request sent before that event can return a 404. Once the stream has finished, send only the new messages with this field:

```json
"thread": {"type": "continue", "previous_message_id": "<id from message_start>"}
```